**Opus, Sonnet and Haiku IDs that support permission policies**

*Are tool permission policies limited to the newest Opus, or can my Sonnet and Haiku agents use them too?*

All three families are covered. Permission policies in Claude Managed Agents (beta) control which tool calls an agent can run, and these Opus, Sonnet and Haiku models support them:

- **Opus:** `claude-opus-5-6`, `claude-opus-5-5`, `claude-opus-5`, `claude-opus-4-8`, `claude-opus-4-7`, `claude-opus-4-6`, `claude-opus-4-5-20251101`
- **Sonnet:** `claude-sonnet-5-6`, `claude-sonnet-5-5`, `claude-sonnet-5`, `claude-sonnet-4-6`
- **Haiku:** `claude-haiku-5-5`, `claude-haiku-4-5-20251001`

Note that two of the IDs carry a date suffix, `claude-opus-4-5-20251101` and `claude-haiku-4-5-20251001`. You choose the model with the `model` value when creating the agent, for example `model="claude-sonnet-5-6"` in Python.